**Our SMTP relay needs no login. I copied the sample mail config for self-hosted Claude Managed Agents, kept `username: mailer`, and skipped the password. No emails arrive. What's wrong?**

The leftover username is the problem. `mail.username` (`CMA_MAIL__USERNAME`) is the name that your server signs in to the SMTP server with, and it works as a pair with `mail.password`. Set both or set neither, because with only one of them the server can't send email.

Since your relay needs no sign-in, remove the line and set no password:

```yaml
mail:
  host: smtp.example.com
  from: cma-server@example.com
  recipients:
    - alerts@example.com
```

The username has no default. For an SMTP server that does require sign-in, keep `username` and supply the password as `CMA_MAIL__PASSWORD` in the server's environment.